One date column is all that a theater box-office platform keeps per security event, and its developers keep overwriting it: sometimes with the moment the event happened, sometimes with the moment it was saved.

The OCSF 1.6.0 mapping for Compliance API Security posture activities keeps three separate values. (OCSF is the Open Cybersecurity Schema Framework, an open schema for security events.)

- `time` is the activity's `created_at`, an RFC 3339 string, converted to milliseconds since the Unix epoch and truncated to a whole number.
- `metadata.original_time` is the same `created_at` string, unchanged.
- `metadata.logged_time` is when you stored the activity (`stored_at`), in epoch milliseconds.

```json
{
  "time": 1794495872517,
  "metadata": {
    "original_time": "2026-11-12T15:04:32.517208Z",
    "logged_time": 1794495910000
  }
}
```

The digits `208` beyond the millisecond are cut from `time` but survive in `metadata.original_time`.